A finance report on Claude token consumption and spending asks for something different from product analytics like commits per developer or weekly active users. For token usage and cost data, Anthropic offers one API that works whether the organization is a Claude Console organization or a Claude Enterprise organization. That API is the Usage and Cost Analytics API.